**When Claude Duet checks out with Shop Pay, what card does it actually use?**

It uses a one-time card. Every purchase that Claude Duet makes through Shop Pay, Shopify's wallet, gets a one-time card that works only for that purchase. The card is also scoped to the amount you approved.

In practice, you approve the purchase after clicking "Review in Shop Pay," and Claude Duet pays with a card tied to that single purchase and that approved amount. If you ask Claude Duet for something else later, that purchase needs its own approval and uses its own one-time card. Shop Pay is available only in Claude Duet, a research preview for Pro and Max plans in the US.